The per-token input price of a Claude model, multiplied by an image's visual-token count (its number of 28×28-pixel patches), gives an estimate of what the image costs. Claude Haiku 4.5, on the standard tier, charges $1 USD per million input tokens, so 1,000 images at 1000x1000 px come to about $1.30 USD. Claude Opus 5.6, on the high-resolution tier, charges $4 USD per million, putting the same set at about $5.18 USD. On Opus 5.6, 1,000 images at 3840x2160 px cost about $19.14 USD.